**A nightly job that queries the same PDF again and again (Python SDK)**

A script asks Claude a series of questions about one annual report and wants citations on every answer. Embedding the base64 PDF in each Messages API call would repeat the same data. A single upload avoids that, with each call carrying only an identifier.

```python
for question in questions:
    cited_response = client.messages.create(
        model="claude-opus-5-6",
        max_tokens=1024,
        messages=[
            {
                "role": "user",
                "content": [
                    {
                        "type": "document",
                        "source": {"type": "file", "file_id": file_id},
                        "title": "Annual Report",
                        "citations": {"enabled": True},
                    },
                    {"type": "text", "text": question},
                ],
            }
        ],
    )
```

Here `file_id` is the `id` returned by the Files API upload.